Organization cost controls for Claude Code vary with the way the organization accesses it, and there are three routes: a Claude for Teams or Enterprise plan, the Claude Console, or a cloud provider. Usage through the Console or a cloud provider is billed per token to the organization. Where an organization mixes sign-in methods, the method each developer authenticated with determines how that developer is metered.